On Monday morning, staff at a publishing house report that their messages fail in the desktop app. Sam, the on-call administrator, remembers that the option for provider review of risky actions was enabled on Friday, and he needs people working again before debugging the proxy.

For Claude Desktop on third-party (3P) with an LLM gateway, the recovery has three steps: turn off `inferenceGatewayAutoModeServerChecks` (Server-side Auto mode checks, since version 4.16336.0), turn off **Allow Auto mode**, and have users restart. Both settings need to be off.

The fallback reduces protection. While `inferenceGatewayAutoModeServerChecks` is off, Manual shell commands in the Claude tab get no check. Sam then examines the gateway, which must forward the `anthropic-beta` value and the `safeguards` session details, and return `safeguard_results` and tool-use IDs, all unchanged.